**`claude plugin validate --json`**

`--json` is a flag that Claude Code 2.1.259 (September 2, 2026) added to the `claude plugin validate` command. With the flag, the command produced its validation report in a machine-readable form:

```
claude plugin validate --json
```

The installed Claude Code version can be checked with `claude --version`.